Claude Fable 5.1, configured as the Managed Agents advisor for a low-effort Claude Opus 5 executor, was called heavily in Anthropic's Chartography chart-reading runs of August 30, 2026. The executor, which is the model doing the task, consulted it on 88% of tasks in each of two runs. The runs scored 63.0 and 67.0, at $0.47 USD a chart. Of the 219 advisor replies, 4 were written by Claude Opus 5 instead of Fable 5.1, and each substitution followed a production safety filter stopping the advisor's own reply.